`max_iterations_reached` is one of the `result` values of the `span.outcome_evaluation_end` event in Claude Managed Agents (beta), where a grader evaluates an agent's work against an outcome's rubric over a capped number of iterations. After this result, the session does not go `idle` at once. One final acknowledgment turn comes first, and then the transition happens. The grader runs no further evaluation.